Suppose an application sends Claude API requests that should share one prefix, yet nothing is ever read from the prompt cache. The fix starts with comparing the rendered bytes of two such prompts, since some input differs between them even though no error reports it. That hidden difference is called a silent invalidator, and its symptom is a `cache_read_input_tokens` value of zero in `usage` on request after request.